A solo trademark attorney comes back from a two-week trial and cannot remember which client files are open or which one the assistant is currently working in. In the ip-legal plugin of Anthropic's claude-for-legal repository, the overview comes from one command:

```
/ip-legal:matter-workspace list
```

A matter workspace is a folder holding one client engagement's context. The command goes through `matters/*/matter.md`, pulls the status from each file's front-matter or first few lines, and prints a table:

| Slug | Client | Matter type | Status | Opened | Active |
|---|---|---|---|---|---|

The active matter carries a `*`, so the attorney can see at once where new work will be done. Closed matters stored in `_archived/*` are listed too, if there are any, under their own "Archived" heading.